Justin Wexler, President of Netomi, described his vision of the agentic web, in which a website becomes a digital world that responds to each visitor, in these words: "Every customer has a unique experience, but they're all interacting with the same brand, grounded in its knowledge, values, and policies." Netomi builds the AI that large enterprises use to help their customers online.